A furniture-assembly guide app hires contractors in waves. Its cloud engineer has written a Deny policy that stops long-lived keys from calling Claude, and now has to pick a place for it. She wants it to apply to people who haven't been hired yet.

The keys are long-term bearer tokens (Amazon Bedrock API keys), which call Claude in Amazon Bedrock without request signing. How far the policy reaches depends on its attachment point.

Attached to one IAM user, it blocks that user's tokens and no others. Attached to a member account in AWS Organizations as a service control policy (SCP), it blocks the tokens of all IAM users in that account, and users created later are included.

The SCP matches her goal, because future contractors' IAM users fall under it without further work. In either place, the policy prevents using long-term tokens, not generating them.